To save typing, Diego covered a whole folder of token files with one wildcard pattern in his Claude Code settings on Linux. He expected his tools to read placeholders, but sandboxed commands now cannot read those files.

In `sandbox.credentials.files`, a `mask` entry falls back to `deny` for certain paths, such as a glob, a file over 8 MiB, or a file that isn't UTF-8. `deny` blocks reads, whereas `mask` supplies a sentinel copy on Linux and WSL2. Diego should list each credential file individually:

```json
{ "path": "~/.config/gh/hosts.yml", "mode": "mask", "injectHosts": ["api.github.com"] }
```

A related mistake is leaving mask fields such as `extract` or `injectHosts` on an entry whose mode is `deny`. Claude Code accepts those fields there but ignores them.